**We install Claude Code with npm instead of the native installer. Which hosts can I drop from the allowlist?**

With an npm install, or a binary distribution that your organization manages itself, end users don't need `downloads.claude.ai` for the native installer or the native auto-updater. The exemption covers only those two uses. The other uses on Claude Code's network allowlist apply regardless of install method, including plugin executable downloads from `downloads.claude.ai`.

Your install method also adds a dependency: npm and bun installs need their package registry, `registry.npmjs.org`, unless your organization mirrors it. Claude Code also uses that registry for plugin installs and for `npx`-launched MCP servers.